**Skipping the login selection screen in Claude Code**

Claude Code has a login selection screen, and some users would rather not go through it. A way to bypass that screen arrived on June 24, 2025, as part of version 1.0.32. It took the form of a setting, not a slash command, and the name of the setting is `forceLoginMethod`.